How can a newly configured caller prove that its setup works when Anthropic hasn't sent the organization any Safety Cases? The status code settles it: 200 means the caller is able to list cases, and an empty result doesn't change that. The same check holds on Claude Platform, Claude Platform on AWS, and Claude Models on Google Cloud (Anthropic managed). The request to send is the one that lists Safety Cases in the beta Safety Cases API, and like every other request to that API it needs the `anthropic-version` header.